**Q: Oak's resources are free to use and change, but I still have to credit Oak. Have I got that right?**

You have. Oak National Academy's Claude connector listing says that Oak is completely free to use and that "Every Oak resource is free to use and adapt for your pupils." The content is licensed under the Open Government Licence v3.0, and attribution to Oak is required. In practice, a teacher who takes Oak quiz questions and reworks them for a class pays nothing for the resource but needs to attribute it to Oak National Academy.